To understand an example Claude Code hook, a reader needs its code, the configuration that registers it, and an account of its behavior, motivation and pitfalls. The anthropics/claude-code-playground repository on GitHub supplies all of these inside each hook's folder under `claude-code/hooks/`. The code is the hook script(s), and registration is shown in a `settings.json` snippet. A README, modeled on `_template/README.md`, covers what the hook does, why it was written and what to watch out for.